The `cold-start-interview` skill belongs to the law-student plugin in Anthropic's claude-for-legal repository, where it interviews a student about classes, bar plans, learning style and study materials. Before it commits the plugin config, the skill tells Claude to re-read every captured answer in order. That pass looks for three things: contradictions between answers, specifics that drifted from one part of the interview to another, and skipped gaps that are worth naming while the student is still there.